# Design Note: Rendering Streamed Claude Replies in a Chat Page

**Goal.** A web chat page shows Claude's reply while it is being written. The server uses the Anthropic TypeScript SDK and relays its stream with `new Response(stream.toReadableStream())`. The browser rebuilds it with `MessageStream.fromReadableStream(res.body!)`, which offers `.on("text")` and `finalMessage()` and needs no API key. The relay forwards every event, thinking and tool calls included.

**Decision 1: subscribe to text.** The page displays text only, so it listens with `.on("text", ...)`. The callback gets the delta, the newest fragment of the reply, as a plain string. Filtering `content_block_delta` events by hand would give the same text with more code.

**Decision 2: batch the rendering.** Deltas arrive for each token or chunk, and touching the DOM for every one can mean excessive updates. The page buffers a few before rendering. The batch size of five below is this project's own choice.

```typescript
import { MessageStream } from "@anthropic-ai/sdk/lib/MessageStream";

const stream = MessageStream.fromReadableStream(res.body!);
let pending: string[] = [];

const flush = () => {
  output.textContent += pending.join("");
  pending = [];
};

stream.on("text", (delta) => {
  pending.push(delta);
  if (pending.length >= 5) flush();
});

try {
  await stream.finalMessage();
  flush();
} catch (err) {
  flush();
  status.textContent = "Reply incomplete";
}
```

Here `res` is the fetch response, and `output` and `status` are page elements. The last `flush()` renders whatever remains in the buffer.

**Decision 3: label partial replies.** If the stream is interrupted, the page may hold only part of the answer. It keeps that text visible and marks it incomplete, so a reader does not mistake it for a finished reply.